**Keeping only part of a proposed edit in Claude Code for VS Code**

A proposed edit from Claude Code may contain some changes you want and some you don't. In the VS Code extension, v2.1.275 or newer, you can decide on each while reviewing the edit one change at a time. Place the cursor on a change, then keep it with the Accept Change at Cursor command or revert it with Reject Change at Cursor. No shortcut keys are assigned to either command.